Every client of a wedding-planning app has a `seating.txt`, and Claude revises each one many times as guests reply. The developer's safety copies are named after the file alone, so they keep overwriting each other.

These revisions come through Claude's text editor tool (`str_replace_based_edit_tool`), and backing files up before an edit is left to the application. A Python helper can give every copy its own name by putting a UUID in front of the base name:

```python
import os
import shutil
import uuid

def backup_file(file_path, backup_dir):
    backup_name = f"{uuid.uuid4()}-{os.path.basename(file_path)}"
    if os.path.exists(file_path):
        return shutil.copy(file_path, os.path.join(backup_dir, backup_name))
    return None
```

If the seating file exists, the helper copies it into `backup_dir` and returns what `shutil.copy` returns. For a path that doesn't exist, such as a new couple's first plan, it returns `None`. Keep `backup_dir` outside the directories that Claude can edit.